**`/ultrareview` and `claude ultrareview` wait time**

`/ultrareview` and `claude ultrareview` are the slash-command and command-line forms that wait on cloud reviews in Claude Code:

```
/ultrareview
claude ultrareview
```

Claude Code 2.1.260 (September 3, 2026) improved both so that they waited up to 45 minutes for long-running cloud reviews. The previous wait had been 30 minutes.